Seconds after her first test call, a developer on a board-game rules helper refreshes the dashboard and sees nothing. Her cofounder also asks which model is eating the budget. They run on Claude Platform on AWS, the Anthropic-operated Claude API billed through AWS Marketplace.

Two Claude Console pages cover both concerns. **Usage** shows token usage by model, workspace, and dimension, and its data can take a few minutes to appear after a request, so an empty view right after a call calls for a short wait. **Cost** breaks costs down by model and workspace, which answers the cofounder.

AWS Cost Explorer is the wrong tool for the per-model question. It shows the aggregated Claude Consumption Unit (CCU) line item. For detail, the pair signs in to the Claude Console, where the Developer role is enough to read usage and cost.